**Calling Message Batches with the wrong credential**

Your app holds a customer's access token from Claude Platform linked billing (beta) and uses it to call Message Batches. The call is refused, because some Claude API endpoints, this one included, don't accept customer tokens. Authenticate as your operator service account for those endpoints. The refusal is identifiable as a `403 permission_error` that comes with no error code.